**Q: Back when we used Claude's global routing opt-out, it applied to everything we sent. Can one call now be routed differently from the next?**

Yes. The legacy opt-out was an organization-level setting that restricted all requests to US-based infrastructure. One of the two mechanisms replacing it is the `inference_geo` parameter, which each API call can set to `"us"` or `"global"`. With the Python SDK:

```python
client = anthropic.Anthropic()

response = client.messages.create(
    model="claude-opus-5-6",
    max_tokens=1024,
    inference_geo="us",
    messages=[{"role": "user", "content": "Draft a release announcement."}],
)
print(response.usage.inference_geo)
```

The parameter works on Claude 4.6 and later models, and earlier models return a 400 error. The value must also appear in the workspace's `allowed_inference_geos`. A workspace migrated from the opt-out allows only `"us"` until you change that setting.